A question about something from August 2026 falls inside the most dependable knowledge range of Claude Opus 5.6 and Claude Sonnet 5.6, which runs through Oct 2026. It falls after that range for Claude Fable 5.2 and Claude Haiku 5.5 (Jun 2026), and well after it for Claude Opus 4.8 (Jan 2026, which is its training data cutoff too). The date through which a model's knowledge is most extensive and reliable is called its reliable knowledge cutoff.